**Refreshing digests for a single MCP skill**

File digests that an MCP host holds for an Agent Skill can go stale if the skill is updated after they were fetched, because any entry captures only one moment, whether it came from a listing or from a single lookup. Updating them does not require walking the server's whole catalog through `skills/list`. The Skills Extension, SEP-2640 (created 2026-04-23, Final), has the host repeat its `skills/get` call for that one skill's URI.